`API_TOKEN` carries the setup token into the Docker Compose `setup` service when you rerun setup for a Claude Enterprise MCP tunnel. Run this from the deployment directory and paste the token when prompted:

```bash
(
  printf 'Setup token: '; read -rs API_TOKEN; echo
  export API_TOKEN
  docker compose run --rm -T -e API_TOKEN setup </dev/null
)
```

Setup puts its certificate authority (CA) and the proxy's server certificate in `data/`, and a CA already present there is kept. The log closes with `init completed successfully`.